**zoom-meeting-sdk-windows: raw video flags**

The zoom-meeting-sdk-windows skill, part of the partner-built Zoom plugin in anthropics/knowledge-work-plugins, explains three flags that ffmpeg and ffplay take for raw video from the Zoom Meeting SDK for Windows. `-video_size WxH` sets the frame dimensions, for example 1280x720. `-pixel_format yuv420p` selects the I420/YUV420 planar format. `-f rawvideo` declares raw video input with no container. All three appear in the skill's playback command:

```cmd
ffplay -video_size 1280x720 -pixel_format yuv420p -f rawvideo output.yuv
```